**Default classifier reviewing despite a custom choice: check the policy**

Auto mode in Claude Code may keep checking actions with its default classifier model even though you picked a different one. One cause is a model policy that excludes your pick. Review continues in that case, only on the default model rather than yours. Replacing the value of `CLAUDE_CODE_AUTO_MODE_MODEL`, the classifier-selection variable in v2.1.302 or later, with a policy-allowed model resolves it.